**My teammate's Agent Skill errors out on a Unix system when it reaches a script path. Why?**

*She wrote it on a Windows laptop, and the instructions mention `scripts\helper.py`.*

The backslash is the likely culprit. Windows-style paths cause errors on Unix systems, whereas Unix-style paths work across all platforms. For that reason, file paths in an Agent Skill should always use forward slashes, and the rule holds even when the author works on Windows.

| Avoid | Use |
|---|---|
| `scripts\helper.py` | `scripts/helper.py` |
| `reference\guide.md` | `reference/guide.md` |

Search the Skill's files for backslashes in paths and convert each one. No separate Windows version of the paths is needed, because the forward-slash form works there too.